A platform engineer wrote a small factory function that builds Claude API clients for traffic going through the company proxy. Its signature borrows two type names from the `anthropic` package for the proxy and transport arguments. After the move from `0.x` to version 1 of the Anthropic Python SDK, neither name can be imported.

Version 1 removed `anthropic.Transport` and `anthropic.ProxiesTypes`, along with `anthropic._types.AsyncTransport` and `anthropic._types.ProxiesDict`. The top-level exports were unused aliases of `httpx` types, and the SDK's HTTP layer now runs on `httpx2`, an API-compatible fork of `httpx` maintained by the Pydantic team. The engineer takes the types from `httpx2` directly:

- `httpx2.BaseTransport` replaces `anthropic.Transport`.
- `httpx2.AsyncBaseTransport` replaces `anthropic._types.AsyncTransport`.
- `httpx2.Proxy` replaces the proxy types, and a proxy URL string such as `"http://my.proxy.example"` also works.